To read raw audio in a Zoom Video SDK application on Windows, code needs the samples, their size and their format. The samples come as 16-bit PCM from `GetBuffer()`, the size in bytes from `GetBufferLen()`, the rate in Hz from `GetSampleRate()`, and the channel count from `GetChannelNum()`, where 1 means mono and 2 means stereo. A timestamp is available from `GetTimeStamp()`. All five methods belong to `AudioRawData`, which the Windows API reference in the partner-built Zoom plugin (anthropics/knowledge-work-plugins) documents.

```cpp
// data_ is an AudioRawData*
char* pcm = data_->GetBuffer();
unsigned int bytes = data_->GetBufferLen();
unsigned int hz = data_->GetSampleRate();
unsigned int channels = data_->GetChannelNum();
unsigned long long ts = data_->GetTimeStamp();
```